Finding out why a Claude-powered app still fails certain eval cases requires reading the transcripts, each one far enough to identify the root cause. When an iterative improvement loop has stopped moving the test score, this reading covers all failures left in the train split (the cases open to inspection during tuning), and each is placed in a bucket by cause. The job goes to a newly spawned, isolated analyzer subagent, and the round it occupies is the categorization round of eval hill-climbing.